An operator of community game servers has an agent on Claude Opus 4.1 that edits config files, runs scripts and clicks through a hosting dashboard. It offers a "take back last edit" button, and an allowlist compares each requested command with approved strings, character for character.

Moving from Claude Opus 4.1 or earlier to Claude Fable 5.2 takes three tool changes. First, upgrade the text editor, code execution and computer use tools to their latest versions. Second, name the text editor `str_replace_based_edit_tool` and delete the code that uses its `undo_edit` command, so the button can no longer rely on it. Third, allow for trailing newlines wherever a tool call's string parameters are matched exactly, for example in Python:

```python
allowed = command.rstrip("\n") in approved_commands
```

The step groups for Claude Opus 4.5, 4.6 and 4.7 or earlier apply to this agent too.